The `lessons.md` template in Anthropic's On-Call Kit defines three entry formats for its incident log. The incident entry is the default and records a resolved incident or a died hypothesis. The investigation entry covers a long or inconclusive investigation that is worth its trail. The GOTCHA one-liner captures a surprise from a tool or the environment that is not itself an incident. The template, in the anthropics/oncall-kit repository, includes a layout and at least one example for each kind.